**One of our services verifies agent tokens from self-hosted Claude Managed Agents and blocks a few agents by `sub`. That value is stable across releases, right?**

Not across an upgrade from 0.17.0 or earlier. The new release gives the `sub` claim a different format, so a deny rule written for the old format silently stops applying, and the agents it named are no longer blocked by it.

Match on the `agent_id` claim instead. If your service trusts tokens from several issuers, match on `iss` as well. Update the rules while the old release is still running.